**Q: Risk section of the chief of staff agent's sample hiring report in claude-cookbooks: how is it organized?**

The sample `hiring_decision.md` report, produced for the made-up TechStart Inc in the Claude Agent SDK chief of staff agent example, sorts eight risks into three categories: financial, operational and market. Every risk carries an impact level, a probability and a mitigation. "Management Bandwidth", an operational risk, is rated MEDIUM impact at 60% probability, and its mitigation is to hire an Engineering Manager before or concurrent with the engineers.

A Risk Mitigation Dashboard closes the risk analysis, giving each category an overall level, priority actions and an owner. Financial is MEDIUM-HIGH and owned by the CFO, operational is MEDIUM and owned by the VPE, and market is MEDIUM and owned by CEO/VPE. The ratings are sample data.